**Diagnosing a Claude Code hook that has no effect on Monitor commands**

When a hook doesn't run for a shell command from the Monitor tool, one cause is an `if` condition naming Monitor under a `Bash` matcher that lacks Monitor. When it does run but `allow` and `updatedInput` are ignored, look at the input. Receiving a Bash call means a `Bash` matcher without Monitor, with no `if` or one like `Bash(tail *)`, which needs v2.1.314 or later. Receiving the Monitor call's own input means the matcher includes Monitor or is omitted, but the `if` field names Bash.